`content: null` on a `compaction` block means threshold compaction (beta) wrote no summary, and such a block is dangerous as the start of a new Claude API message thread. The API ignores it and reports no error, which leaves the new thread holding none of the conversation. The behavior differs under the `compact-2026-09-04` beta header: with that header on the request, the API answers with a 400 error instead of ignoring the block.